A designer on a corporate development team wants the most important bullets in an acquisition target profile to stand out, and proposes a colored vertical stripe running down their left side.

The tear-sheet skill in the S&P Global plugin, part of Anthropic's anthropics/financial-services repository on GitHub, forbids that. Its instruction reads: "Do not apply left-border accents to any bullet sections." The stated reason is technical. Left-border styling renders inconsistently in docx-js, the library used to generate the Word document, and it creates visual artifacts.

To make signature sections distinct, the skill uses indentation and differences in text size instead. Analysis bullets such as Strategic Fit and Integration Considerations, for instance, are already offset from body text by a 0.25" left indent with a hanging indent for the bullet character, which gives the designer visual separation without the stripe.